# Refusals Compared: Request Checks and Chain Checks in the Zoom Plugin's Patterns

The authorization-patterns reference in the partner-built Zoom plugin for Claude (anthropics/knowledge-work-plugins) offers sample logic for a developer's own backend. It refuses work at two levels: a single incoming request, and a chain of Zoom API calls.

## A single request

The decision flow asks four questions in order, and the operation executes only if every answer is yes. Scopes are the named permissions on an OAuth token.

| Order | Check | Response on failure |
|---|---|---|
| 1 | Token present | 401 Unauthorized |
| 2 | Token valid | 401 Invalid Token |
| 3 | Required scopes held | 403 Insufficient Scope |
| 4 | Resource access | 403 Forbidden |

## Three kinds of 403

The same status code can call for different fixes, so the reference separates three common errors.

| Error | Cause | Solution |
|---|---|---|
| `insufficient_scope` | Token missing required scope | Request additional scopes |
| `forbidden` | User lacks resource access | Check user permissions |
| `access_denied` | Admin-only operation | Use admin account |

## A chain of operations

A missing scope is reported differently inside `executeWithDegradation`, the function that runs a list of operations and checks the token's scopes ahead of each one. If an operation has `required: true` and the token lacks its scopes, the function throws, which fails the whole chain:

```javascript
throw new Error(`Missing required scopes for ${op.name}: ${op.requiredScopes.join(', ')}`);
```

A scope shortfall therefore takes the form of a 403 Insufficient Scope response in the request flow, whereas for a required step in a chain it is a thrown error. That error names the operation and lists all of the operation's required scopes, separated by commas.